Diego's team reaches Claude through Amazon's cloud, and its services are written in Ruby. He wants to run Anthropic's managed agent product there too. He has also noticed that very large chunks in streamed responses take a while to process.

Anthropic Ruby SDK 2.16.0, released on 2026-12-01, is the version that fits. It added support for Claude Managed Agents on Amazon Bedrock, so a Ruby project on 2.16.0 or later has SDK support for that combination.

The release also carried a client performance improvement: it decoded large streaming events faster, which bears on Diego's second observation. Finally, it added the `storage_not_ready` error code, which he can include wherever his code handles API errors by code.